One session can run with a different `model`, `system`, `tools`, `mcp_servers` or `skills` value while the stored agent and its version stay exactly as they were. Whichever of those fields is supplied fully replaces the agent's own, and the form that carries them is `{"type":"agent_with_overrides","id":…}`. Holding a session to one version calls for `{"type":"agent","id":…,"version":N}`, and a plain string gets the latest version. All three are ways of filling in `agent` for a session in Claude Managed Agents.